**Where an Admin API key is not accepted**

An Admin API key won't authenticate every call in Anthropic's beta Organization API. Some endpoints accept only an OAuth access token carrying the `org:admin` scope. Among them are the ones that manage federation issuers, the ones that manage federation rules, and the ones that handle the workspaces of a federation rule, so a caller needs such a token before using any of those three groups.